**A greenhouse tool whose sensor reads drift out of place**

Claude helps a vertical farm adjust its lighting through a Go program that uses the Anthropic Go SDK's tool runner, the helper that executes tools for Claude. One tool polls sensors and times each poll. In the trace, the Claude calls sit apart from the daily-adjustment job, and the polls sit apart from the tool.

For the first gap, call the SDK from inside one of your own OpenTelemetry spans, here the span for the adjustment job. The SDK's spans then nest under it. Confirm as well that the tracer provider, the object that creates spans and passes them to your exporter, is set up correctly and registered before the calls you want traced.

The second gap has a Go-specific fix. The tool runner passes a `ctx` to your tool. Start the polling spans from that `ctx`, and they nest under the tool span.